`is_error` signaling is how Claude API tool use reports a failed tool without crashing the program. The code returns the error text in a `tool_result` block (the block that carries tool output) with `is_error: true`. Claude, `claude-opus-5-6` in Anthropic's tutorial example, can then retry with corrected input, ask the user for clarification, or explain the limitation. The flag is the only difference from a successful result. In Python, with `block` as the requesting `tool_use` block and `run_tool` as the developer's function:

```python
try:
    content = json.dumps(run_tool(block.name, block.input))
    tool_results.append(
        {"type": "tool_result", "tool_use_id": block.id, "content": content}
    )
except Exception as exc:
    tool_results.append(
        {
            "type": "tool_result",
            "tool_use_id": block.id,
            "content": str(exc),
            "is_error": True,
        }
    )
```